The `/research-synthesis` skill in Anthropic's Design plugin (repository anthropics/knowledge-work-plugins) lists six kinds of input that it accepts. They are interview transcripts or notes; survey results, either as CSV or as pasted data; usability test recordings or notes; support tickets or feedback; NPS/CSAT responses; and app store reviews. From this material the skill produces themes, insights and recommendations.